**Q: Surely outcomes are already stable on the newest models like `claude-opus-5-6`, and the beta label only hangs on for the older ones?**

No, the label has nothing to do with model age. Outcomes in Claude Managed Agents are in beta on every model, so `claude-opus-5-6`, `claude-fable-5-2` and `claude-haiku-4-5-20251001` all carry the same status. Switching to a newer model does not get you a non-beta version of the feature.

An outcome tells a session what "done" looks like. You describe the end result and supply a rubric, which is a required markdown document of scoring criteria. A grader checks the agent's work against the rubric, and the agent iterates until the outcome is met or its iterations run out. Whichever model you choose, the beta header `managed-agents-2026-04-01` is required.